The `product` field on a Get Connector Usage row (`GET /v1/organizations/analytics/connectors`, Claude Enterprise plan) names the product that produced the row's activity. Its possible values are `chat`, `claude_code`, `cowork`, `office_agent`, and `chat_cowork_unified`, the last standing for Chat and Cowork unified (Cowork's features inside claude.ai chat). These are the canonical Cost & Usage product names. The field is present only when the request grouped by `product`, using `group_by[]=product`.